The example driver in Anthropic's Computer Toolset Quickstart does no scaling. It sends the VNC desktop's screen as it is, and when it connects it refuses a screen wider than 1920 or taller than 1200. It also doesn't handle a screen that changes size while it is connected. The README notes that a larger screen may need scaling to fit the model's image limits, after which the coordinates would have to be scaled back.